**Does the person who set everything up receive the bucket failure emails?**

*A colleague insists the alerts always go to whoever did our org's setup. I thought it was tied to permissions. We use customer-owned storage with Enterprise Frontier Safeguards.*

Each of you is right for different platforms. When a check of an Enterprise Frontier Safeguards (EFS, beta) customer-owned bucket fails, Anthropic usually emails the organization members who can manage encryption keys. On Claude Platform on AWS and on Claude Models on Google Cloud (Anthropic managed), the email usually goes to the person who completed the organization's setup instead.

Both cases say "usually", so an email isn't guaranteed. For an Amazon S3 bucket, watch for new objects under `slab/` or `safeguards-data/slab/` while sending requests, rather than waiting for a message.